`/add-commerce-flow` in the commerce-builder Claude Code plugin wires a flow's tools differently by project type. A Python project imports the registry and executor from the anthropics/commerce-agents reference, so wiring means implementing the backend methods behind the tools. A ported project does that and also ports the handlers from the role's `executor.py` and the tool contracts from one of these files:

```
shopping-agent/core/shopping_agent/tools/registry.py
merchant-agent/core/merchant_agent/tools/registry.py
```

Any method whose system is missing becomes a typed stub, and the flow runs against stubs first.